Why would Claude API code that works on a Node.js server fail to work out of the box in front-end code loaded by a web browser? The reason is credential protection: browser use could expose your API credentials. To avoid that exposure, the Anthropic TypeScript SDK (`@anthropic-ai/sdk`) has web browser support disabled by default.